Three things are true of a host that has finished switching its Claude Enterprise MCP tunnel to a second Docker Compose project without a gap. The original project no longer exists, because the final command removed it. A project flag isn't needed to see what is running, since `docker compose ps` alone reports the replacement's containers. The replacement's name, which the `NEW` shell variable held until it was unset, is now stored in the deployment directory's `.env` file. The setting that carries it there is `COMPOSE_PROJECT_NAME`.